**bash + text editor, caching on. Extra config?**

*Claude API. Giving a refactoring bot both tools. Need to know if either wants its own cache setup.*

Neither does. Bash and the text editor are both standard client tools, and they add no caching considerations of their own to a request that uses prompt caching. Treat them like any other entry in `tools`: add the marker below to whichever tool comes last in the array, and the definitions from the first tool up to that point are cached as one prefix.

```json
"cache_control": { "type": "ephemeral" }
```

The general invalidation rules still hold. Changing a tool definition invalidates the tools, system and messages caches, and changing `tool_choice` invalidates the messages cache.